Pointing a repository's sessions at a folder inside the base folder works for most folders on a Claude Code 2.1.329 self-hosted runner running at `--capacity 1`. With a capacity greater than 1, naming a folder there halts start-up, and if another repository's session overlaps one, the runner refuses that session. The option governed by these rules is `--repository-folder`.